**How Claude for Desktop learns which MCP servers to use**

Connecting a Model Context Protocol (MCP) server, for example the tutorial's C# weather server, to Claude for Desktop involves editing a JSON file by hand in a text editor. If that file is absent from the app's configuration folder, it must be created before any servers can be listed in it. Its name on macOS, Linux and Windows alike is `claude_desktop_config.json`.